**The Claude Cookbook's SMS assistant: `send_text_to_user` and `get_customer_info`**

`send_text_to_user` sends a text message to a user, and `get_customer_info` looks up customer data by username. These are the two tools of the Cookbook's text-messaging assistant, which passes them as `tools` through the Anthropic Python SDK's `client`:

```python
response = client.messages.create(
    system=system_prompt,
    model="claude-haiku-5-5",
    max_tokens=4096,
    tools=tools,
    tool_choice={"type": "any"},
    messages=messages,
)
```

`system_prompt` holds the assistant's instructions and `messages` the user's text. With `any`, Claude Haiku 5.5 must call one of the two tools, so it either sends a text or fetches more customer information. Claude Opus 5.5, Claude Sonnet 5.5 and Claude Fable 5.1 reject this setting with a 400.